A manufacturer runs self-hosted Claude Managed Agents to help technicians troubleshoot factory equipment. Now and then a safety classifier declines a question, which is called a refusal, and the turn ends with the session idle. An engineer sketches a wrapper service that would notice each decline and resend the question to a second model.

Before building it, the engineer should know that on self-hosted Claude Managed Agents, the team's own server can request a fallback model on its behalf. A fallback model is another model that takes over a refused request. Anthropic's "Model fallback" guide describes how this works for self-hosted deployments.

Having the server make that request fits better than resending as is, since the same request to the same model usually draws another refusal. The technician app should still check `session.status_idle` events, treating a turn as refused when `stop_reason.type` or `stop_details.type` is `refusal`.